Three different failures show up in the logs of a TypeScript plant-care app on Claude Sonnet 5.6: a thrown parse error, a null result, and trouble that began once live web lookups were added.

All three trace to `client.messages.parse()`, the helper in the Python and TypeScript Claude SDKs that validates structured outputs (schema-constrained JSON) against a schema. It raises an error when the JSON is cut short. It leaves `parsed_output` null when `content` is empty. Both can happen with `stop_reason: "schema_enforcement_failed"` on Claude Opus 5.6 and Claude Sonnet 5.6, so catch the error and test for null.

The third comes from position: `messages.parse()` reads the first `text` block, while the JSON should be read from the last. For requests with server tools such as web search, call `messages.create()` with `output_config.format`, confirm `stop_reason` is `end_turn`, and parse the last `text` block.